`$(go env GOPATH)/bin` is the directory that receives the `ant` binary when you install the Claude Platform CLI from source. That install method needs Go 1.26.11 or later. The first command below performs the install, and the second adds the directory to your `PATH`, a step needed only if it isn't listed there already.

```bash
go install github.com/anthropics/anthropic-cli/v2/cmd/ant@latest
export PATH="$PATH:$(go env GOPATH)/bin"
```